A first-year associate is asked to review a first-pass patent memo for completeness and has no checklist of what it should contain.

If the memo came from the `fto-triage` skill in the ip-legal plugin of Anthropic's claude-for-legal repository, the skill's template supplies that checklist. After the disclaimer that the memo is not a freedom-to-operate opinion, and after the triage result, nine sections appear in this order:

```markdown
## Subject
## Search scope
## Patents identified
## Claim charts — first pass
## Open questions
## Signals (not confirmed patents)
## Recommended next steps
## Willfulness note
## Citation verification
```

The Signals section is kept separate from Patents identified. It holds items such as competitor filings and litigation in the technology space, each of which the template describes as "a reason to search harder, not an identified patent."